**Q: Battlecard from the competitive-brief skill: what is it, and what's on it?**

According to the competitive-brief skill in Anthropic's marketing plugin (repository `anthropics/knowledge-work-plugins`), a competitive battlecard is "a one-page reference for sales and marketing teams." The card has ten content sections: Header, Quick Overview, Their Pitch, Strengths, Weaknesses, Our Differentiators, Objection Handling, Landmines to Set, Landmines to Defuse and Win/Loss Themes. The skill adds maintenance guidance on keeping the card current. In its terms, "landmines to set" are questions to ask prospects early that highlight your advantages, and "landmines to defuse" are questions that competitors might encourage prospects to ask you, paired with prepared responses.